**The Notification hook in Claude Code**

A Notification hook is a command you configure Claude Code to run when Claude needs your attention. It can play a sound or run any custom command, and it works in any terminal. The hook doesn't replace the built-in notification; both run. This makes it an option for terminals that receive no desktop notification from Claude Code, such as Warp or the VS Code integrated terminal. Those terminals have a second choice as well: setting `preferredNotifChannel` to `"terminal_bell"`, which makes Claude Code send the bell character.